A weather-dashboard project has a launcher script that has grown awkward. Each night it looks up the agent, picks the environment, attaches a GitHub repository and a few files, sends an opening message, and relies on a separate timer to run at all.

In Claude Managed Agents, a scheduled deployment holds all of those pieces in one object. It bundles what a session needs: the agent, the environment and, optionally, files, GitHub repositories, memory stores and vaults. Two further fields make it recur. `schedule` says when to fire, and `initial_events` holds the events that kick off each run. Each firing creates a session autonomously.

The project should check its environment type first, since `file` and `github_repository` resources need a cloud environment. The feature is in beta under the `managed-agents-2026-04-01` header, which the SDK sets automatically for `client.beta.deployments.*` calls.